A chat interface that shows Claude Mythos 5.2 replies token by token cannot reuse its request unchanged as a cache refresh, because the Claude API rejects `stream: true` when `max_tokens` is 0. Dropping streaming for that single call solves the conflict at no cost, and the next user-facing request can stream again. The cache match survives because Claude prompt caching compares the prompt prefix, and `stream` is a transport option that sits outside it.